**`ClaudeAgentOptions.resume` with a forked session**

`ClaudeAgentOptions.resume` takes a session ID and makes the agent load that session's history and continue from it. In the Python Claude Agent SDK it is how a fork becomes a live conversation. `fork_session()`, available since `claude-agent-sdk` v0.1.51, only writes a transcript file to disk and does not run the agent, so the fork sits idle until it is resumed.

```python
fork = fork_session(source, directory=DEMO_DIR)
opts = ClaudeAgentOptions(cwd=DEMO_DIR, resume=fork.session_id)
```

Passing `opts` as the `options` argument of `query()` starts the agent on the forked history. `source` is the original session's ID, and `DEMO_DIR` is the project directory.